**What kinds of Zoom Phone integrations does the Zoom plugin for Claude have patterns for?**

The partner-built Zoom plugin, kept in Anthropic's knowledge-work-plugins GitHub repository, has a Zoom Phone skill with a high-level scenarios file. That file lists eight integration patterns:

1. Smart Embed CRM softphone
2. Click-to-call from a lead table
3. SMS follow-up automation
4. Call disposition and notes pipeline
5. Real-time supervisor dashboard
6. Call history modernization
7. Call handling admin automation
8. Blended Phone + Contact Center journey

The file lives at `partner-built/zoom-plugin/skills/phone/scenarios/high-level-scenarios.md`. Each pattern gets a one-sentence description of the approach, such as the events, webhooks or APIs to use.